A startup founder is bringing on a backend engineer and a visual designer in the same week. To save time he plans to hand both the same schedule and give each a substantial project on the first afternoon.

The tips in the `/onboarding` skill of Anthropic's HR plugin (anthropics/knowledge-work-plugins) advise against both ideas. The first tip is to customize for the role, on the grounds that "An engineer's onboarding looks different from a designer's." The second is not to overload Day 1: "Focus on setup and relationships. Deep work starts Week 2."

Following that advice, the founder runs `/onboarding` once for each hire, so role-specific items such as tools, reading and goals differ between the two plans. Day 1 goes to setup and meeting people, Week 1 includes only a first small task or project, and the substantial projects wait until Week 2.